**I'm mocking Claude's token endpoint in tests. What should my fixtures for a billing connection contain?**

For a `billing:attribution` connection in Claude Platform OAuth (beta), every fixture needs `access_token`, `token_type` (`Bearer`), `expires_in` (seconds, at most `3600`), and `scope`. Both grants, `authorization_code` and `refresh_token`, return those four. This is a code exchange where the customer didn't approve `offline_access`:

```json
{
  "access_token": "<access token>",
  "token_type": "Bearer",
  "expires_in": 3600,
  "scope": "workspace:inference",
  "connection_id": "ocon_01HV9Z"
}
```

Vary the three conditional fields in other fixtures. `connection_id` comes only from the `authorization_code` grant, so drop it from refresh responses. `refresh_token` appears only when the customer approved `offline_access`. `refresh_token_expires_in`, the seconds until that token expires, is absent whenever `refresh_token` is.